Projects that were private in the earlier version of Claude Security may be visible to more people once they have moved to the latest version. According to Anthropic's November 23, 2026 Claude changelog entry, one group of members in a Claude Enterprise organization can now see these formerly private, moved projects: those who have the permission named "View all projects."